**Where did `DEFAULT_VERSION` go in the Ruby Vertex and Bedrock clients?**

I have a small helper that prints `Anthropic::BedrockClient::DEFAULT_VERSION` at startup, and another for the Vertex client. Both were fine until I upgraded the Claude Ruby SDK to the release for API version `2026-10-21`. Did I get the namespace wrong?

**Answer:** Your namespace was right, but the constants no longer exist. The Ruby SDK release for API version `2026-10-21` removes both of these:

- `Anthropic::VertexClient::DEFAULT_VERSION`
- `Anthropic::BedrockClient::DEFAULT_VERSION`

Search your project for `DEFAULT_VERSION` and take out any references to those two constants as part of the upgrade, including the ones in your startup helpers.